**`analytics.usage.list` with `time_bucket_width="1d"` (Python SDK)**

`client.beta.organization.analytics.usage.list` in the Anthropic Python SDK reproduces the legacy Usage and Cost API's daily report through the Usage and Cost Analytics API (beta). Use daily buckets, the same grouping as before, and `limit=1000`.

```python
client = anthropic.Anthropic()

rows = client.beta.organization.analytics.usage.list(
    starting_at="2026-09-01T00:00:00Z",
    ending_at="2026-09-08T00:00:00Z",
    time_bucket_width="1d",
    group_by=["model"],
    limit=1000,
)

for row in rows:
    print(f"{row.starting_at} {row.group.model}: {row.usage.total_tokens}")
```

Adding `order_by=time&order=asc` to the request puts days in order. Then group rows by `starting_at` and fill zeros for missing days, except recent days, whose data might not have arrived.